To cache everything in a Claude API request through its last cacheable block, without picking a block by hand, a Rust program sets the cache option on the whole request. In the `anthropic` crate, which is the beta Rust SDK, this is the `cache_control` setter on `MessageCreateParams`, given the value `CacheControl::ephemeral()` from `anthropic::types::messages`.

```rust
use anthropic::types::messages::CacheControl;

let message = client
    .messages()
    .create(params.cache_control(CacheControl::ephemeral()))
    .await?;
```